**My admin told me "HIPAA is enabled" for our Claude organization. Can I take that to mean Claude Code has the HIPAA configuration too?**

Ask what exactly was enabled, because an organization can have HIPAA enabled for chat only. In that arrangement, no HIPAA configuration is applied to Claude Code, and none is applied to Cowork.

Chat-only is one of two alternatives an organization might have in place of the unified HIPAA configuration, the Claude Enterprise setting that includes chat along with Claude Code (local mode), Cowork (local mode), and several cloud features. The other alternative is the earlier HIPAA configuration for Claude Code (local mode) and Cowork (local mode). If yours is chat-only, check separately when your Business Associate Agreement (BAA) with Anthropic extends to Claude Code.